**Why only some requests carry a proof**

Aiko builds an authorization server and is reading its traffic from an MCP Inspector test. She enabled key-bound tokens together with company sign-in, expected a signature on every step, and suspects a bug because the early steps have none.

The behavior is intended. DPoP (RFC 9449, defined for MCP by an experimental extension) produces sender-constrained tokens. It is off by default and is set per server, for example with `--dpop` in the CLI. Enterprise-managed authorization (`oauth.enterpriseManaged`) signs the user in at the enterprise identity provider (IdP), exchanges the sign-in for an ID-JAG, and redeems the ID-JAG at the resource authorization server.

With both on, the Inspector signs the ID-JAG redemption and presents the resulting token with DPoP proofs. The IdP sign-in and the ID-JAG exchange are not signed.